# Post-incident notes: the rate-limit branch that never ran

**System.** A TypeScript support bot sends multi-turn conversations to the Claude API with `@anthropic-ai/sdk`.

**Symptom.** Rate-limited requests were logged as generic failures, and none was scheduled for a later retry.

**Cause.** The handler tested `Anthropic.APIError`, the base class of the SDK's errors, before anything else:

```typescript
if (error instanceof Anthropic.APIError) {
  console.error("Generic failure");
} else if (error instanceof Anthropic.RateLimitError) {
  console.error("Rate limited - retry later"); // never reached
}
```

`Anthropic.RateLimitError` extends that base class, so the first test always matched.

**Rejected fix.** One engineer proposed looking for a phrase inside `error.message`. The team declined, since errors from this SDK are to be identified by their typed exception class and never by matching strings.

**Adopted fix.** The checks now go from the most specific class to the least specific, with the base class last:

```typescript
import Anthropic from "@anthropic-ai/sdk";

const client = new Anthropic();
const messages: Anthropic.MessageParam[] = [
  { role: "user", content: "My order hasn't arrived." },
  { role: "assistant", content: "When did you place it?" },
  { role: "user", content: "Last Monday." },
];

try {
  const response = await client.messages.create({
    model: "claude-opus-5-6",
    max_tokens: 16000,
    messages,
  });
} catch (error) {
  if (error instanceof Anthropic.BadRequestError) {
    console.error("Bad request:", error.message);
  } else if (error instanceof Anthropic.AuthenticationError) {
    console.error("Invalid API key");
  } else if (error instanceof Anthropic.RateLimitError) {
    console.error("Rate limited - retry later");
  } else if (error instanceof Anthropic.APIError) {
    console.error(`API error ${error.status}:`, error.message);
  }
}
```

**Follow-up.** The retry job must keep the complete `Anthropic.MessageParam[]` history. The Claude API is stateless and the bot does not use a message thread, so a retried request needs the full conversation, not only "Last Monday."